**Q: Our Team report lists Chat, Cowork, and Chat and Cowork unified all on the same date. I assumed the whole organization flips over at once. Is the report broken?**

The report can look like that without anything being wrong. Counting for the new unified Claude experience, which merges chat and Cowork into one conversation, follows each member individually. The test is whether that member has access to the unified experience at the moment the usage happens. If they do, the usage is filed under Chat and Cowork unified. If they don't have access at that moment, it doesn't count toward that line. For this reason, a Team organization's reports can show all three lines on a single day.